**Hi! First time tagging Claude projects. Could a value be something like `Sales, North America`, or does it need to be a slug?**

That value is fine. Project tag values sent through the Claude Admin API (project tags are in beta) can contain spaces and commas, so no slug is needed. The length must be 1 to 256 characters, which rules out an empty string.

Watch the edges of the text. A value can't begin or end with whitespace, so trim anything pasted from a spreadsheet. It also can't start with `anthropic:`, and that check ignores case: `Anthropic:sales` and `ANTHROPIC:sales` are both disallowed. Tabs, line breaks, other control characters and invisible characters are excluded as well.